Several support tickets about one recurring problem can each rate as low priority when judged alone. The repetition is still a reason to act: the recurring issue is raised as a pattern and escalated, whatever modest priority the separate tickets carry. This practice, summed up as "Flag patterns," is the seventh triage best practice in the `/ticket-triage` skill of Anthropic's customer-support plugin.